The first prompt that Ibrahim drafted for his nonprofit's board workbook squeezed the income statement, a dozen ratios and three charts onto one tab, with every refinement requested at once.

Two recommendations for Claude's Excel Skill (`xlsx`, available through the beta Skills API) apply to him. Both appear in the Claude Cookbook notebook "Claude Skills for financial applications" (October 15, 2025), a Python example that runs on `claude-sonnet-5-5`, and both rest on its authors' testing.

The first is to focus each sheet on one specific purpose, such as P&L (Profit & Loss), metrics or charts. The second is to add complexity incrementally: start simple, then enhance.

Ibrahim rewrites the prompt so that one sheet holds only the P&L table and another holds only the metrics. He generates that plain version first, looks it over, and then asks for the extra ratios and charts in later requests.